A weekly review meeting at a catering company decides which outside tools employees may link to Claude Enterprise. A developer is building the agenda page, with buttons to say yes, say no, or bar a tool.

The Connectors API, in beta, provides the data and the actions through an Enterprise Admin API key. With `read:connectors`, the page can show the organization's connectors, what each custom role allows on them, members' connector requests, and existing blocks. The buttons need `write:connector_requests`, which approves and denies connector requests and sets and removes blocks.

The two names do not mirror each other: the read scope ends in `connectors`, the write scope in `connector_requests`. The write scope does not cover read endpoints, so the page's key needs both, selected by the primary owner.